"Which header switches this on?" asks a developer at a pet-sitting marketplace, who wants the backend to tell Claude about a sitter's cancellation while the owner is still chatting.

No beta header is involved. The feature is the Claude API's mid-conversation system message, a `role: "system"` entry placed inside `messages[]`, and what matters is the model and the platform. These models accept it:

- Opus: Claude Opus 4.8, Claude Opus 5, Claude Opus 5.5, Claude Opus 5.6
- Fable: Claude Fable 5, Claude Fable 5.1, Claude Fable 5.2
- Mythos: Claude Mythos 5, Claude Mythos 5.1, Claude Mythos 5.2
- Sonnet: Claude Sonnet 5.5, Claude Sonnet 5.6
- Haiku: Claude Haiku 5.5

Claude Sonnet 5 does not support it. If the marketplace runs a listed model on a platform that offers the feature, the cancellation notice goes after the owner's latest message and the cached history is preserved.